# How Microsoft 365 data reaches Claude Desktop on third-party inference

An organization that deploys Claude Desktop on third-party inference can let Claude read its Microsoft 365 data: Outlook mail and calendar, OneDrive, SharePoint, and Teams. Access runs through a connector that the organization registers in its own Microsoft Entra tenant. There are two connectors, and they differ mainly in where data and tokens travel.

**The remote connector** is hosted by Anthropic. Claude Desktop on the user's device calls a connector service in Anthropic's infrastructure, and that service calls Microsoft 365. Data in transit therefore passes through Anthropic's infrastructure, which is based in the United States. Anthropic does not collect or store any data that transits through the server. Tokens are handled on the server side as well, through an on-behalf-of exchange in Anthropic's infrastructure.

**The local connector** is built into the desktop app and runs on each user's device. Claude Desktop calls Microsoft 365 directly, so all Microsoft 365 traffic stays between the device and Microsoft. Tokens are acquired and stored on the device, and neither Microsoft 365 data nor tokens pass through Anthropic's infrastructure.

One thing is the same for both connectors. Whatever Claude reads, whether an email, a file, or a Teams message, becomes part of the conversation, and the conversation goes to the organization's inference provider. The choice of connector determines the path between the device and Microsoft 365. It does not keep the content that Claude reads away from the inference provider.